**The `compact-2026-09-04` beta**

`compact-2026-09-04` is the Claude API beta for on-demand compaction. It gives keep-tail compaction (summarizing older turns while keeping the newest verbatim) and background compaction (swapping a summary in later) an append-only form. That matters on models with preserved thinking, such as Claude Fable 5.1, where rewriting earlier turns invalidates the thinking blocks that follow the edit. Treat the beta's form as one more scheme to measure. The before number is the result of running the existing scheme with `drop_block`, the setting that drops thinking blocks failing the check.